**Q: One of our organizations asked me to adjust a setting for them. I'm the tenant admin on Claude for Government, but I've only ever worked with the tenant-wide page. How do I get to theirs?**

As a tenant administrator, you can open an organization's Config page and act on that organization's behalf. In the Claude for Government admin portal, take these three steps:

1. Select **Switch to org view**.
2. Choose the organization you want to work on.
3. Go to **Settings > Config**.

You will land on that organization's own Config page rather than the tenant-level one. It should feel familiar, because the Config page works the same way at both levels and shows the same list of settings.